**Q: Quick check: the API zero data retention setting in the Compliance API settings response is the one for Claude Console organizations, correct?**

Correct. When you call `GET /v1/compliance/organizations/{organization_id}/settings` in the Claude Compliance API, the API zero data retention setting is reported for Claude Console organizations. It is one of the settings that report a compliance arrangement with Anthropic, which are the exception to the rule that settings administrators cannot change are omitted.

Keep it distinct from the Claude Code zero data retention setting, which is reported for Claude Enterprise organizations. The API zero data retention value describes the arrangement at the organization level, and a retention setting on an individual workspace is not reflected in it.